Lua LSP is a plugin listed in the Claude marketplace at claude.com/marketplace/plugins/lua-lsp, under the tagline "Lua language server for code intelligence". It integrates the Lua Language Server with Claude Code in order to provide intelligent code assistance for Lua development. The language server is the component that supplies code intelligence, such as go-to-definition and diagnostics, and the plugin makes those capabilities available to Claude.